Two agents in a newsroom's fact-checking tool were configured with the `multiagent_20261001` type on self-hosted Claude Managed Agents 0.20.0. One passes source-tracing and date-checking to subagents. The other got the setting as an experiment and never had subagents. The newsroom's developer must now redeploy an older release and wants both to keep working.

Left unchanged, an agent whose `multiagent` type is `multiagent_20261001` runs into trouble on the old release, which either refuses its sessions or drops its subagents. The fix depends on the agent:

| Agent | Change |
| --- | --- |
| Has subagents | Change the `multiagent` type to `coordinator`. |
| Has no subagents | Remove `multiagent`. |

The delegating agent therefore becomes a `coordinator`, and the experimental one loses its `multiagent` field. Both edits are made while 0.20.0 is still running, before the old release is redeployed.